# Decision Guide: Separating Tenants' Custom Agent Skills

This guide is for teams building a multitenant product on the Claude Skills API, where each customer (tenant) has custom Agent Skills, meaning uploaded folders of instructions, scripts, and resources.

**What is the boundary between tenants?** The workspace is the isolation boundary for custom Skills. The recommended layout is one workspace per tenant, which gives that tenant's Skills hard isolation from all the others.

**How many tenants will there be?** The default limit is 1,000 workspaces per organization. A product with 300 tenants fits within it at one workspace each. A product expecting 2,500 tenants does not, and the team needs to contact its account team for more.

**Which platform serves the requests?** On two cloud platforms, access to workspaces is controlled by the provider's IAM (identity and access management), and the two behave differently.

| Platform | How IAM treats workspaces |
|---|---|
| Claude Platform on AWS | An IAM policy can name a workspace to grant or deny access to it. |
| Claude Models on Google Cloud (Anthropic managed) | An IAM role applies to every workspace in the Google Cloud project. |

With Claude Platform on AWS, access can be decided workspace by workspace, since a policy can single out one workspace.

Claude Models on Google Cloud (Anthropic managed) works at the project level. Workspaces inside one project don't limit who can read, use, or manage their resources. If two tenants' workspaces share a project, a role in that project applies to both of them, so splitting tenants into workspaces within that project does not restrict access.